**Which works better for stopping Claude Sonnet 5 from explaining things my users already know: a list of bad replies to avoid, or samples of good ones?**

Samples of good ones. With Claude Sonnet 5, positive examples that demonstrate the right level of concision tend to be more effective than negative examples or instructions about what not to do.

Adding prompt instructions aimed at one specific kind of verbosity, such as over-explaining, is a sound approach. The framing is what matters. For a developer-facing tool, you might include a typical user question followed by the tight answer you'd like to see, so Claude Sonnet 5 has a target to imitate instead of only a prohibition.